**A plugin command was refused with a policy message**

A Claude Code plugin command that stops with wording about enterprise policy or your organization has run into a restriction your administrator deployed. Read the exact message to find the setting behind it, so you know what to request. A refused marketplace (a catalog that plugins install from) points to `strictKnownMarketplaces` or `blockedMarketplaces`. A refused flag such as `--plugin-dir` points to `disableSideloadFlags`, and a refused `command`-sourced plugin usually points to `disableCommandPluginSources`. All of these belong to the organization's managed settings.